Not every night ends with a clean "paged and answered". An infrastructure engineer at a publishing house acknowledged a page and then said nothing more, and later the same alert went off again. His teammate, writing up the night, asks how such in-between cases get recorded.

The paging-log template in Anthropic's On-Call Kit (`templates/paging-log.md` in anthropics/oncall-kit) gives partial states their own lines in the Ladder field, the part of an entry that traces escalation. It names three. The ack-then-silence nudge covers a page that was acknowledged and followed by silence. Re-fire-after-ack covers an alert that fires again after acknowledgement; it counts as a new decision, so it gets a new entry. Page-unconfirmed covers a page that is not confirmed and goes to the fallback path. For this night, the teammate would look for a nudge line and a second entry for the re-fire.